Companies that support several brands or several stores can handle them from a single inbox, according to a helpdesk vendor listed in the Claude marketplace. Its customers are also said to manage social media comments and direct messages (DMs) with the product, and to apply quality assurance (QA) to 100% of conversations. The vendor making these statements is Richpanel, on its Richpanel AI listing.